**The aging clause in Claude Tag's stalled-deals prompt**

"How long has each been there" is the actionable half of Claude Tag's stalled-deals prompt for Slack:

```text
@Claude which deals are stuck in stage 3, and how long has each been there?
```

The first half identifies the deals stuck at the named stage. The second half asks for aging, meaning how long each deal has been in that stage, and aging tells the sales team which deal to work first.